**Step 1: rulebook, dependency map, gap inventory**

Step 1 of Anthropic's six-step process for code migrations with Claude Code, published July 16, 2026, builds three foundations. The rulebook says how to translate the code. The dependency map orders the implementation workstreams. The gap inventory lists places where code will need to be refactored rather than just translated. Order matters in this step: the rulebook must be written before the gap inventory, since the inventory is defined by what the rulebook's defaults won't cover. Once both exist, they are tested together in a joint audit.